One column in a music streaming company's plugin report is titled "Threat found." It copies a single scan field, and some rows describe a scan problem instead of a threat.

That field, `content_scan.reason` in the Claude Enterprise Plugins API, does two jobs. When `assessment` is `warn` or `fail`, it names the main concern, or is `null` if the scan reported none. When `status` is `errored`, it explains why there is no `assessment`. In every other case it is `null`. The report should check `status` and `assessment` before choosing a column.

Spelling depends on the request. The `warn` and `fail` values use underscores, as in `credential_exposure`, but a request that sends the `ce-plugins-2026-09-01` beta gets hyphens, as in `credential-exposure`. The value `other` covers any other concern, including one newer than the documented list.